The migration guide for Claude Opus 5.6 addresses applications built on the Messages API. Its starting points are Claude Opus 5.5, earlier Opus models, and Claude Sonnet 5 or later. It supplies the new model ID, thinking block rules, the request settings that return errors, and a checklist for each starting model. Agents that run on Claude Managed Agents fall outside its scope, because they have separate steps for moving an agent to a new model.